**After our move from standalone Claude Design, everybody suddenly sees a bunch of design systems in their menu in Claude. Why?**

Most likely the Organization-wide sharing setting was on during the move. With that setting on, most published design systems that aren't private are shared with everyone in your organization when they move from standalone Claude Design (claude.ai/design) to Claude. They also show up in each person's design system menu, which explains the longer list your colleagues are seeing. This doesn't happen on individual plans, where nothing is shared.